A help desk technician gets a ticket from the marketing team: they want their AI assistant linked to the company's video hosting account and need to know what must be in place first. They also ask whether the assistant would gain more access than the person using it.

The company uses Brightcove, so the relevant piece is the Brightcove MCP server, which connects Claude to a Brightcove account. Its Claude marketplace listing gives two requirements. The first is an MCP client that supports remote servers with OAuth. The second is a Brightcove account with the MCP server enabled.

The access question has a direct answer as well. Sign-in uses OAuth 2.0, and every action runs under the user's Brightcove account permissions. The technician can close the ticket by checking the client's support for remote servers with OAuth and confirming that the server is enabled on the account.